A product manager comes back from three days off and finds activity in half a dozen Slack channels. She wants one overview of what happened across all of them rather than scrolling through each in turn.

The partner-built Slack plugin in the GitHub repository anthropics/knowledge-work-plugins has a command for this job. It is called channel-digest, and it lives in the file `partner-built/slack/commands/channel-digest.md`. Its description reads: "Get a digest of recent activity across multiple Slack channels."

She gives the command her channel names, separated by commas. It instructs Claude to look up each channel, read its recent messages and return a single digest with a short summary for every channel. According to the plugin's README, she needs Cursor IDE or the Claude Code CLI installed, and her workspace admin must have approved MCP integration for the Slack workspace.